`onZoomIdentityExpired()` and `onZoomAuthIdentityExpired()` are similarly named methods of the Zoom Meeting SDK's IAuthServiceEvent interface, and they mean different things. The former signals that the Zoom identity has expired and the token needs regenerating. The latter is a 10-minute warning that the Zoom auth identity is expiring soon. Neither takes parameters, as the Zoom plugin's Windows guide shows:

```cpp
void onZoomIdentityExpired() override;
void onZoomAuthIdentityExpired() override;
```